The release manager of a beekeeping-advice app is filling in a risk register. The app sends several Claude models a token allowance for reasoning before they answer, and the register needs a support label beside each model.

That allowance is extended thinking, set on the Messages API with `thinking.type: "enabled"` and `budget_tokens`. A model listed for it carries one of two labels. Claude Mythos Preview, Claude Opus 4.5 and Claude Haiku 4.5 are "Available". Claude Opus 4.6 and Claude Sonnet 4.6 are "Deprecated". The register also needs a platform column, because platforms list different models: the Claude API lists all five, while Microsoft Foundry hosted on Azure lists Claude Haiku 4.5 alone.

The feature as a whole is legacy and deprecated, with adaptive thinking as the recommended alternative. Claude 4.7 and later models reject a request that uses it and return a 400 error.